**`%USERPROFILE%` and Claude Code install permissions on Windows**

`%USERPROFILE%` is the folder under which the Claude Code install writes on Windows; the native binary, for example, sits at `%USERPROFILE%\.local\bin\claude.exe`. Your user account can write to this folder by default, so directory permission problems rarely affect Windows installs. When a Claude Code install does fail on permissions, its error message names the path that it couldn't create or write.